Signing in to Claude Academy, Anthropic's free learning site, is what saves a learner's course progress and makes it possible to earn completion badges. The sign-in uses a Claude account, and a free one is sufficient. A paid plan isn't required, and neither is a work account: a personal Claude account works. Browsing the catalog is the part that needs no sign-in.